Two practical benefits depend on which account you connect to Claude Tag. You want to tell Claude's actions apart in each tool's logs, and you want to cut off Claude's access without disturbing anyone's own access. Both come from giving each service an identity that you control and that is set aside for the agent, instead of a personal login. A native service account or a seat like `claude@yourcompany.example.com` serves as this dedicated identity.